**Three Early Customers of Claude's Tool Use, Compared**

Anthropic's May 30, 2024 announcement of tool use, the feature through which Claude interacts with external tools and APIs, profiled three customers. They differed in industry, in the work they gave Claude, and in what they reported.

| | StudyFetch | Intuned | Hebbia |
|---|---|---|---|
| Business | AI-native learning platform | Browser automation platform | Building an AI knowledge worker for leading financial and legal services firms |
| Claude's role | Powering the personalized AI tutor Spark.E | Data extraction within Intuned's cloud platform | Complex, multi-step customer workflows |
| Model named | "Claude with tool use" | Claude 3 Haiku | Claude 3 Haiku |
| Spokesperson | Ryan Trattner, CTO and Co-Founder | Faisal Ilaiwi, Co-Founder | Divya Mehta, Product Manager |

StudyFetch integrated tools that tracked student progress, navigated course materials and lectures, and created interactive user interfaces. Trattner said that Claude with tool use powered the company's live voice-enabled AI tutoring sessions and that the integration took just a few days. His was the one account with a figure for the outcome: a 42% increase in positive human feedback since implementation.

Intuned's evidence came from its own testing. Ilaiwi said that after accessing Claude 3 Haiku with tool use and running Intuned's benchmarks on it, "we realized the quality, speed, and price combination is unmatched."

Hebbia's account listed tasks instead of measurements. Mehta said that the company used Claude 3 Haiku for "generating live suggestions, automating prompt writing, and extracting key metadata from long documents."